**Q: We run our own Exchange server and bought Outlook 2019 outright. If that's too old, could staff just use Claude from the Outlook app on their phones?**

None of those setups works with Claude for Outlook. The add-in requires Exchange Online through Microsoft 365, and mailboxes hosted on Exchange on-premises, meaning on your own server, are not supported. The perpetual and volume-licensed editions of Outlook 2016 and Outlook 2019 are also unsupported.

Phones are not a workaround, since Claude for Outlook supports neither Outlook on iOS nor Outlook on Android. The supported clients are Outlook on the web, new and classic Outlook on Windows with a Microsoft 365 subscription, and Outlook on Mac with a Microsoft 365 subscription and macOS 13.3 or later.